An advisor in a hurry hopes the drafted write-up will explain, without her input, why trimming a stock fund is worth the tax bill. The Rebalance Rationale Memo in Anthropic's Claude for Financial Advisors plugin leaves that argument to her. The last line of its Tax & Cost Considerations section reads:

```
- Why benefits outweigh costs: [only as the advisor stated it in this conversation — otherwise "— advisor to complete"]
```

The template has Claude fill in this explanation only as she stated it during the conversation. If she has said nothing on the point, the line shows "— advisor to complete". In this plugin Claude organizes and presents information, while judgment and advice belong to the advisor. To finish the line, she tells Claude her reasoning or writes it into the memo herself.